**Error code `slack_channel_enabled`**

`slack_channel_enabled` is the value of `error.details.error_code` that comes with HTTP 400 when the Claude API's beta Remove Slack Channel endpoint (`DELETE /v1/organizations/claude_tag/slack_channels/{id}`) refuses a removal. It applies while `enabled` resolves to `true` for the Claude Tag channel. The resolved value is the one a read with `include_inherited=true` returns. The fix is to set `enabled` to `false` on the channel and then send the removal. The check exists so that a channel in use is not removed by mistake.